**Review comments on an internal wiki draft: "Trace destinations for Claude"**

The draft under review explains where our OpenTelemetry traces from the Claude API and the Anthropic SDK may be sent. It reads:

```text
Partners: Datadog, Dynatrace, New Relic, Elastic,
Grafana Cloud, Honeycomb. No others are listed.
```

**Comment 1: the list is incomplete.** Anthropic names 19 partner platforms, and the draft has six. The missing 13 are Amazon CloudWatch Omni, Arize AI, Braintrust, Databricks, Langfuse, LangSmith, Mixpanel, PostHog, Pydantic Logfire, Raindrop, Sentry, Snowflake, and Splunk. Please delete the last sentence.

**Comment 2: describe the six you kept.** Readers need something to tell them apart. Datadog combines AI-powered observability with security, Dynatrace presents observability built for the age of AI, and New Relic is an intelligent observability platform. Elastic builds on open source, Grafana Cloud is open observability that is fully managed, and Honeycomb is an observability platform too.

**Comment 3: our data team will look for control planes.** Add Databricks, a unified AI control plane covering observability and evaluation, and Snowflake, an agentic control plane with built-in observability and governance. Both can receive Claude traces.

**Comment 4: product engineers are missing.** PostHog is an all-in-one platform for building products, and Pydantic Logfire delivers production-grade observability for AI as well as general workloads. Each is a partner destination for Claude OpenTelemetry traces and deserves a line.

**Comment 5: define the term.** Open the page by saying that a trace is the full record of one request through a system.